Usage terms can block proprietary protein sequences from reaching a prediction tool: the CamSol web server's terms exclude them, and TANGO is under an academic licence. Aggrescan3D and NetSolP likewise have terms to check first. For that reason a heuristic over sequence windows substitutes for dedicated aggregation and solubility prediction until a user adds those tools to `TOOLS.md`, where the calls for each installed tool are described. NetMHCIIpan, academically licensed, was similarly not run for T-cell epitope load. These omissions are listed in Anthropic's binder-gauntlet back-tests page in anthropics/life-sciences.